Deployment instructions in a file header can mislead here: the documentation copies of the Amazon S3 setup files for Enterprise Frontier Safeguards (EFS), one CloudFormation and one Terraform, both say how to deploy, yet neither should be deployed or used as the origin of a trust policy. A setup made from either won't pass **Test setup**. The customer runs the file from the **Connect storage** dialog box's Create in AWS step instead. The copies lack Anthropic's AWS organization ID and show `o-xxxxxxxxxx` in its place.